**Briefing: the Base44 plugin in the Claude plugin marketplace**

Base44 has a plugin in the Claude plugin marketplace on claude.com. Its stated purpose is building and deploying Base44 full-stack apps, and it supplies skills in two areas: project management through a command-line interface (CLI), and development with a JavaScript/TypeScript software development kit (SDK).

*Developer tier.* The marketplace shows a developer tier on the listing, and for Base44 that tier is "Verified". A Verified plugin comes from a developer whose identity Anthropic has verified. The label is a statement about who the developer is.

*Contents.* Five skills are included with the plugin:

1. base44-cli
2. base44-remote-dev
3. base44-sandbox
4. base44-sdk
5. base44-troubleshooter

*The production skill.* The last of the five, base44-troubleshooter, is the one aimed at problems in production. According to the listing, it works from two kinds of evidence: backend function logs and workflow run history. The listing names several situations in which to use it, including investigating app errors, debugging function calls, and diagnosing why a scheduled job or an automation failed. A developer whose Base44 app is showing errors in production, or whose automation did not complete, would therefore look to base44-troubleshooter among the five skills.